A memory that an agent deleted can still be present in its memory store after the session was shut down on a self-hosted worker. In Claude Managed Agents (beta), this follows from how a canceled worker tears down: additions and modifications are uploaded, the store directories on the host are cleaned away, and no deletions go out. Only a deletion that a previous sync had already applied to the store takes effect. New and edited files survive the cancellation.